**Secret or certificate: how a Claude apps gateway proves itself to the IdP**

At the identity provider's token endpoint, a Claude apps gateway can present either a client secret or a certificate-based credential. With no explicit choice it uses the secret, selecting `client_secret_basic` or `client_secret_post` according to what the provider advertises. Certificate client authentication needs v2.1.284 or later, plus the private key and certificate supplied as `private_key_pem` and `certificate_pem` inside `oidc.client_assertion`; `client_secret` is then left out. The switch among these three methods is `oidc.token_endpoint_auth_method` in `gateway.yaml`, and the certificate value is `private_key_jwt`.